`updatedInput` is the field a Claude Code `PreToolUse` hook returns to change a tool's input before the tool executes. In auto mode, where a classifier reviews calls, returning it with no `permissionDecision` field carries a risk: Claude Code can deny the call if server-side classifier review hasn't covered the changed input. Interactive terminal sessions and VS Code sessions on a direct connection to the Anthropic API include this text in the denial:

```text
a hook changed this call's input after auto mode reviewed it
```